`GET /v1/organizations/analytics/projects` is an endpoint of the Claude Enterprise Analytics API. It reports daily usage of the new projects experience, which is in beta for Claude Enterprise organizations. This reporting was added on November 30, 2026. It is separate from the classic project usage endpoint, whose results contain classic projects only.